**Q: What strings can `setting` hold in the endpoint changes of a Claude Desktop deployment configuration event? I need to match on them.**

In the Compliance API activity `claude_desktop_deployment_configuration_updated`, each `endpoint_changes` entry identifies the changed endpoint by a path in `setting`:

```
inference.baseUrl
inference.credential.ssoStartUrl
inference.credential.oidc.issuer   (or .authorizationUrl, .tokenUrl, .resource)
otlp.endpoint
banner.linkUrl
mcp.managedServers["<server name>"].url
group_settings["<group id>"].banner.linkUrl
```

A list element is named in brackets by its JSON-quoted name. The last two paths therefore vary with the managed MCP server's name or the group's ID, so match them by pattern. A managed server named `search`, for instance, appears as `mcp.managedServers["search"].url`.